**Making a sample pair unmistakable to Claude**

To show Claude exactly how to respond, a prompt should announce that a demonstration is coming, mark where the input and the answer each begin and end, and fill those slots with real content showing the desired behavior. A line like "Here is a example input with an ideal response" does the announcing, and the XML tags `<sample_input>` and `<ideal_output>` do the marking. Introduction, XML structure and concrete content are the three key elements of a prompt example.

```
<sample_input>
[concrete input]
</sample_input>
<ideal_output>
[ideal response]
</ideal_output>
```